Shared ancestry between the grader and the graded can tilt a score. In an eval of a Claude API application, a grading model tends to rate more highly the responses that read like its own when both models belong to one family. Avoid letting the tested model grade itself, and for narrow results think about a different family or a small jury of judges. The effect is known as self-preference.